A lazy-loading design looked attractive for a property management firm's chat viewer: store only claude.ai chat IDs, then fetch the text whenever someone clicks. The weakness is that an ID can outlast the content it points to.

For Claude Enterprise organizations, chat, file and project content is retained for as long as the organization's retention policy allows, and that policy sets how long the Compliance API can serve it. A chat that has been hard-deleted is not retrievable. Hard deletion happens through the Compliance API itself or after the organization's retention window expires.

Deletion by a user in claude.ai is a different case. That chat stays in the list with `deleted_at` populated and an empty `name`, and its messages come back without content. The viewer should plan for both outcomes, and any text it must display later has to be fetched from `/v1/compliance/apps/chats/{chat_id}/messages` while still available.